Claude Sonnet 4.6 still answers requests, but it is no longer the Sonnet model that Anthropic points developers toward. It came out on February 17, 2026, and its status now reads "Active (legacy)". Retirement will happen no sooner than February 17, 2027, which is an earliest date and not a scheduled shutdown day. Anthropic advises considering a move to Claude Sonnet 5.6, the current Sonnet, and provides a migration guide describing what changes between the two.